A help desk router makes Claude call a ticket-classifying function on every incoming email. It ran on Claude Haiku 5.5, but after the team switched to Claude Sonnet 5.6, each request came back with a 400 error.

The cause is the request's `tool_choice` parameter, which controls whether Claude calls a tool. Type `any` forces a call to one of the provided tools, and type `tool` forces a call to a named one. On the Claude API, these models don't accept forced calls and return a 400 error for both types:

* Claude Fable 5.2 and Claude Fable 5.1
* Claude Mythos 5.2 and Claude Mythos 5.1
* Claude Opus 5.6 and Claude Opus 5.5
* Claude Sonnet 5.6 and Claude Sonnet 5.5

To stay on Claude Sonnet 5.6, the team sets `tool_choice` back to its default type, `auto`, states in the prompt when to use the classifier, and checks each response for a `tool_use` block.